**Which event shows what a Bedrock Managed Agents session is doing**

To tell whether an agent is waiting for the user in a beta Managed Agents session on Amazon Bedrock, look for `session.status_idle`. Active work by the agent is signaled by `session.status_running`. A session that is coming back from an error state and has been scheduled to execute again emits `session.status_rescheduled`. The end of a session is marked by `session.status_terminated`, and that one event type covers both an ending caused by an error and a completed session.